The manager of a hobby store with a huge online catalog watches visitors type vague requests, fail to find anything, and leave. Tidio's Product Recommendation Engine targets this problem. According to Anthropic's customer story, it uses Claude to analyze vague requests, search thousands of products and make personalized recommendations that match subtle requirements. Tidio CTO Marcin Gwizdała gave an example: a visitor to a site selling thousands of RC toys asks, "I'm looking for something for my eight-year-old niece." He said that with just those details, Claude in Tidio's engine "can understand the request, search products, verify age-appropriateness, and recommend matches in six to nine seconds." One Tidio customer, Belasante, generated over $60,000 in additional revenue using this capability.